An invoice-extraction service shares one request builder across all its Claude API calls. The builder sets a structured output format, a stop sequence, and sometimes forces a particular tool. When the developer reuses it to have long sessions summarized by the server, the API rejects the call.

That summarizing call is on-demand compaction (beta `compact-2026-09-04`), requested with `"compaction": {"type": "summarize"}`. A compaction request is rejected if it carries any of these:

- `output_config.format`
- `stop_sequences`
- a `tool_choice` of type `any` or `tool`

The developer adds a branch to the builder that omits all three for compaction. The rest of the conversation's setup stays in place: the request still runs on the conversation's model, under its `system`, `tools` and `thinking` settings, with exactly the `messages` of a request already sent and a `max_tokens` large enough for a summary.